**Which audio files can serve as a voice reference**

Three files per call is the ceiling, and each must be an mp3 or wav running 2-15 seconds, with a size of 15MB or less. These are the limits the QuickDesign skill gives for voice reference clips sent to Seedance 2.0 R2V (reference-to-video). The model takes them through its `audio_urls[]` parameter and treats them as a guide to the voice character it produces. In the QuickDesign CLI, you pass several clips by repeating `--reference-audio`.